**Cleaning up access after removing an untrusted plugin**

Uninstalling a Claude Code plugin leaves two things to check. The first is the marketplace that supplied it: remove that too if its owner has lost your trust. The second is any service you signed in to for the plugin's MCP servers. Look for a connected-apps list in that service and, where one exists, take Claude Code off it. This step is needed because the uninstall doesn't revoke MCP sign-in tokens, which may still be stored on your machine.